A junior associate has a motion due Friday and needs a first pass at the facts and the second argument, written the way the team writes and lined up with the story it is telling the court. The brief-section-drafter skill in the litigation-legal (Litigation Counsel) plugin, part of Anthropic's claude-for-legal GitHub repository, is built for this job. It drafts one part of a brief in house style and consistent with the case theory, with every fact cited, every case checked and every argument tied to the theory. The associate invokes it with the part she wants as the argument:

```
/brief-section-drafter statement of facts
/brief-section-drafter argument II
```

Plain requests also call for it, such as "draft the [section]", "write the statement of facts" or "argument section on [issue]".